**SKILL.md frontmatter of applying-brand-guidelines**

The `SKILL.md` file of `applying-brand-guidelines`, an example skill in Anthropic's claude-cookbooks repository, begins with YAML frontmatter, a metadata block set between two `---` lines. It holds two fields, `name` and `description`:

```yaml
---
name: applying-brand-guidelines
description: This skill applies consistent corporate branding and styling to all generated documents including colors, fonts, layouts, and messaging
---
```

After the closing `---`, the Markdown instructions begin, starting with the heading "Corporate Brand Guidelines Skill".